**Isn't all of fast mode still a research preview? That's what I had in my head.**

That label now fits only one model. Claude Opus 5 is the sole model whose fast mode status is research preview, and it has that status on the Claude API for both the Messages API and Managed Agents. Fast mode here means Claude's premium option for higher output tokens per second.

The other fast mode models, Claude Fable 5.2, Claude Mythos 5.2, Claude Opus 5.6 and Claude Opus 5.5, have the status available wherever they are listed, although their platforms differ. Claude Opus 5 has no fast mode listing on Claude Models on Google Cloud (Anthropic managed or Google managed) or on Microsoft Foundry. To use the preview, contact your account manager.